A risk detection finding in Claude Managed Agents shows three labeled parts once an administrator expands it. **What Claude found** gives a description of the act. **From the transcript** presents the evidence for it. **What to do** recommends a fix. An administrator investigating a flagged agent reads these parts before applying a fix to the agent.